A QA analyst, Mei, had written a Claude Code skill that produced bug investigation notes. With several sessions going in one week, the notes piled up with nothing to show which session each came from, so she labelled them by hand.

Claude Code 2.1.9 (January 16, 2026) added the `${CLAUDE_SESSION_ID}` string substitution for skills, giving them access to the current session ID. A string substitution is a placeholder that is replaced by a real value, here the ID of the session in progress. Mei put the placeholder into her skill's instructions:

```text
Save the investigation notes to notes/${CLAUDE_SESSION_ID}.md
```

Each set of notes was then named after the session that produced it, with no manual labelling.